**Q: If I run the Policy Redrafter in Claude for Legal, it updates our policy document to close the gap, correct? I want to know before I try it.**

It does not edit your document. The Policy Redrafter, an agent in the `regulatory-legal` plugin of Anthropic's Claude for Legal, produces a marked-up policy redraft that closes a gap. That redraft is "a proposal for the policy owner's review, not a direct edit to source documents." The command is:

```
/regulatory-legal:policy-redraft
```

What you get back is a markup to hand to whoever owns the policy. This matches the rule for the whole repository, where every plugin output is a draft for attorney review.